Tracing an attestation (a recorded statement about a security control) back to its author takes one object and one timestamp in Anthropic's Compliance API Activity Feed. For an `org_security_control_attestation_updated` activity with `action` equal to `attested`, the moment of attesting is `created_at`. The person's `user_id` and `email_address`, along with `ip_address` and `user_agent`, sit in the `actor` object, provided that its `type` is `user_actor`.